"Eligible, with restrictions for Covered Models" under zero data retention (ZDR) and "not eligible" under HIPAA: this pair of statuses applies to `/v1/messages` requests sent with `context_management` on Claude Platform. Such requests use context editing, the beta feature for tool use clearing and thinking clearing. The ZDR eligibility does not carry over to HIPAA, and the Covered Models restrictions qualify the ZDR status.